**Q: I've written Foundry apps before, and small CLI mistakes cost me hours. Does the CrowdStrike Falcon Foundry plugin for Claude do anything to catch those?**

It has a CLI guard hook for that purpose. The hook validates commands in order to prevent common failures, and the plugin's marketplace listing gives two examples. One is a command that is missing the `--no-prompt` flag. The other is creating directories manually, which bypasses the app's manifest. According to the listing, the CrowdStrike Falcon Foundry plugin enforces platform-specific patterns that are difficult to learn from documentation alone, and the guard hook's validation of commands is one of the ways it does this.